**From topic to saved draft: the order of events in `draft-announcement`**

The file partner-built/slack/commands/draft-announcement.md, part of the partner-built Slack plugin in the anthropics/knowledge-work-plugins GitHub repository, defines a command that turns a topic into a well-formatted Slack announcement saved as a draft. Its steps run in a fixed order.

**At the start.** The user provides a topic or some context, which reaches the command as `$ARGUMENTS`. Claude asks the clarifying questions that remain open and composes the announcement.

**After composing.** The text goes to the user for review. The command has Claude offer three kinds of adjustment at this point: tone, length or formatting. No draft exists in Slack yet, because creating one waits on the user's approval.

**Once the user approves.** Two Slack tools are used, one after the other:

```
slack_search_channels
slack_send_message_draft
```

The first, `slack_search_channels`, finds the ID of the channel that the announcement is meant for. The second, `slack_send_message_draft`, creates the draft in Slack.

**At the end.** Claude tells the user that the draft is ready in Slack. The command stops short of posting, and the user can review the message and send it from the Slack client.

This sequence gives the user two chances to look at the wording. One comes when Claude presents the composed text and asks for approval, and the other comes in the Slack client, where the saved draft waits until the user sends it.